**Q: I've always thought of Claude's MCP connector as a pure pass-through, so tool definitions and tool results aren't kept anywhere. Is that accurate?**

That picture is wrong. Data exchanged with Model Context Protocol (MCP) servers through the connector is retained according to Anthropic's standard data retention policy. That includes the two things you named: the tool definitions and the execution results.

Zero data retention (ZDR) arrangements don't change this, because the MCP connector is not covered by them. The connector is the beta feature that connects the Messages API to remote MCP servers when a request passes `mcp_servers` along with a matching `mcp_toolset` in `tools`, and its ZDR status is not eligible.